**Cutting off Claude's output at specific text**

Sometimes a response from Claude on Amazon Bedrock should end the instant a certain piece of text appears. A developer arranges this by sending a list of strings with the request. Generation halts as soon as one of them is produced, and the caller receives the text written up to that point, with the matching string left out. Claude Academy's Claude with Amazon Bedrock course refers to the strings in such a list as stop sequences.